**Troubleshooting: "My customer isn't getting EFS"**

This entry is for platforms that offer Enterprise Frontier Safeguards (EFS) to their customers. EFS, in beta for customer traffic, places safety data in a bucket held by the platform or the customer. A user profile is the API record that identifies a customer's requests to Anthropic.

**I marked the customer's user profile as eligible. Isn't that enough?**
No. Where eligibility is required, your part is to check the customer on your own systems and set the mark. The decision to approve or decline then rests with Anthropic.

**Anthropic told us our customers apply directly. Should we mark them anyway?**
No. Under that arrangement you skip both the check and the mark. Each customer applies to Anthropic and holds their own bucket and key.

**The customer isn't eligible. What happens to their traffic?**
EFS isn't available to them through you. Send their requests through a separate workspace that has EFS turned off, since a workspace with EFS on applies it to every request.

**Our customer resells Claude to other businesses. Can we cover those businesses?**
You can't. Customers of your customers have no route to EFS through your platform.

**We're approved to offer EFS, but our product takes open-ended prompts and returns open-ended output.**
That makes the offering promptable, and only some approved companies can offer EFS for one. If you don't know whether yours is among them, ask Anthropic, and do it before starting the setup. Contact your Anthropic account team, or the Anthropic sales team if you have none.